**Will a Claude Science purge ask first, and which folder does it delete?**

No confirmation appears on Windows in Claude Science desktop app 0.1.72 or earlier: the folder that **Data location** shows is permanently deleted, and `%USERPROFILE%\.claude-science` survives if it is a separate folder. From 0.1.73 on, the closed app lists the deletions and waits for `yes`. It then removes `%USERPROFILE%\.claude-science` with the sign-in, environments and projects predating a different data location, while a data location outside that folder is kept. Because the outcomes differ, run `claude-science --version` before `claude-science uninstall --purge`.